A freshly created task list in Anthropic's productivity plugin starts empty, with no sample entries, and is divided into four headings: `## Active`, `## Waiting On`, `## Someday` and `## Done`. All four sit beneath a top-level `# Tasks` heading.

```markdown
# Tasks

## Active

## Waiting On

## Someday

## Done
```

This layout is the template for `TASKS.md`, and the plugin's task-management skill instructs Claude to follow it exactly whenever a new file is made.